**Q: Security reviewer here. When auto-connect links a user to an app, does Claude enforce our MFA and the app's login policies?**

No. For Claude auto-connect, the single thing Claude verifies is that the person belongs to your organization. Anthropic states that Claude does not check single sign-on (SSO), multi-factor authentication (MFA), or the sign-in rules that the connector itself defines. Auto-connect is the feature on eligible Team and Enterprise plans that connects members to a supported app on first use, matched by email, once an admin enables it for that connector. When you review it, treat organization membership as the check Claude performs and don't count on Claude to apply those other controls.